How an application reacts to the end of a response depends on which `stop_reason` values it recognizes, such as `max_tokens`. For an application originally written against Claude Haiku 3.5 or Claude Haiku 3, a move to Claude Haiku 5.5 extends that set by two. One is `model_context_window_exceeded` and the other is `refusal`. Give each of them handling in the code that processes Messages API responses.